On-demand compaction, the Claude API beta `compact-2026-09-04`, defines its cut point by what was sent. The client removes from the front of the history exactly the messages that went into the compaction request, no fewer and no more, and retains no fragment of them. The signed `compaction` block, which holds the summary, takes their place. Whatever the conversation gained after that request remains in the history with its thinking, and that thinking keeps verifying.